Bryan McCann, CTO of You.com, gave a prediction about AI in Anthropic's customer story on his company: "I think the time to execution will drop for many things—using AI is like having access to designers, engineers, PMs, CFOs, etc. This will provide more equal access to knowledge and experience, allowing more people to go from an idea to a business or product much faster." He envisioned AI lowering barriers to entry.